**Question:** Our team uses Claude Code through Bedrock. Am I right that Claude can kick off `/code-review` by itself there now, without me typing the command?

**Answer:** Yes, starting with Claude Code 2.1.246. That release changed `/code-review` so that Claude can also start it on its own in several additional setups. These are Bedrock, Vertex AI and Foundry, connections through the Claude apps gateway, and sessions where telemetry or non-essential traffic is disabled. Your Bedrock setup is on that list, so with 2.1.246 Claude is able to launch `/code-review` there on its own initiative.